**Switching from a key to CLI sign-in**

Suppose a developer exported a Claude API key earlier in a shell session and then ran `ant auth login`, the `ant` CLI's sign-in command, in that same shell. Normally the Claude SDK and the CLI would start using the new credentials on their own. In this session they will not, because automatic use of a sign-in has one exception: it does not apply while `ANTHROPIC_API_KEY` is set.